MCP tasks in Claude Code, announced in public beta on Nov 6, 2026, keep a long job on an MCP server from holding up the session. Anthropic's examples of such jobs are a report export and a build. When the server runs one of these tool calls as a task, the session stays free while the job runs.